**Q: Why not use one cutoff for everybody, say the shop's average time between orders, to decide who's gone quiet?**

The review-reputation skill in Anthropic's Small Business plugin avoids that because a single company-wide average fills the list with annual customers who are perfectly happy. Its churn guidance sets the rhythm per customer: someone counts as quiet only when their current gap has stretched well past their own normal interval between orders. The skill's example table shows the difference. Kirby St. LLC normally orders every 12 months and is at 13 months, so it reads as normal and is left alone. Dana R. normally orders every 3 months and is at 7 months, a shorter silence, yet she reads as quiet and worth a call.